**`"drop_block"` doesn't clean your stored history**

`"drop_block"`, set in `thinking.block_binding.prefix_mismatch_behavior` with the beta header `thinking-binding-controls-2026-08-01`, makes the Claude API drop thinking blocks that became invalid when earlier content changed. The copy of the conversation that you store keeps those blocks. For that reason it is the wrong fix after you have removed a secret, personal data, or injected text from the history. On models with preserved thinking, such as `claude-mythos-5-2`, delete the invalid thinking blocks from the history yourself in those cases, then send the request again.